**How do I make Claude's replies more uniform or more varied now?**

Describe the result you want in the prompt, for instance by asking for the same structure in every reply or for several distinct ideas. Prompting is the method Anthropic recommends on the Claude API for steering model behavior in place of `temperature`, `top_p` and `top_k`. Those fields should be deleted from the request, because API version `2026-10-21` removed them and answers with a 400 error when one is present.